# Checking Zoom AI Companion on Web, Android and iOS: A Comparison

Zoom AI Companion supplies AI features such as meeting summaries and smart recording highlights. An app that embeds Zoom meetings reaches its controls through the Zoom Meeting SDK, and the call depends on the platform. This comparison follows the AI Companion Integration guide in the partner-built Zoom plugin (anthropics/knowledge-work-plugins).

| Platform | Entry point | Status check |
|---|---|---|
| Web | `ZoomMtg` | `getAICompanionStatus()` |
| Android | `InMeetingAICompanionController` | `isAICompanionEnabled()` |
| iOS | `InMeetingAICompanionController` | `isAICompanionEnabled()` |

**Web.** One call reports whether AI Companion is available. According to the guide, meeting settings control the features themselves, and the SDK respects AI Companion settings at both the account level and the meeting level.

```javascript
const aiCompanionStatus = ZoomMtg.getAICompanionStatus();
```

**Android.** The native SDKs for Android, iOS and Desktop use a controller object. The Android example gets it from the in-meeting service and then asks which features are on offer.

```java
InMeetingAICompanionController aiController = 
    ZoomSDK.getInstance().getInMeetingService().getInMeetingAICompanionController();

boolean isEnabled = aiController.isAICompanionEnabled();
AICompanionFeature[] features = aiController.getAvailableFeatures();
```

**iOS.** The Swift example starts from `MobileRTC.shared()` and unwraps the optional result before printing it.

```swift
let aiController = MobileRTC.shared().getMeetingService()?.getInMeetingAICompanionController()

if let isEnabled = aiController?.isAICompanionEnabled() {
    print("AI Companion enabled: \(isEnabled)")
}
```

Three feature constants name the individual capabilities. `QUERY` covers asking AI Companion questions, `SMART_SUMMARY` covers meeting summary generation, and `SMART_RECORDING` covers smart recording highlights. Of the three examples, only the Android one lists the available features.